`content_block_start`, `content_block_delta` and `content_block_stop` are the Claude API stream events that follow a single content block, meaning one piece of a message such as text or a tool_use. `content_block_start` fires as a new block begins. `content_block_delta` fires for each token or chunk and carries the incremental update. `content_block_stop` fires once that block has finished. The Python SDK code below handles all three for text.

```python
with client.messages.stream(
    model="claude-opus-5-6",
    max_tokens=64000,
    messages=[{"role": "user", "content": "Analyze this problem"}]
) as stream:
    for event in stream:
        if event.type == "content_block_start":
            if event.content_block.type == "text":
                print("\n[Response:]")
        elif event.type == "content_block_delta":
            if event.delta.type == "text_delta":
                print(event.delta.text, end="", flush=True)
        elif event.type == "content_block_stop":
            print("\n[Block finished]")
```